**Change request template: deploying an MCP tunnel release with Argo CD**

*Scope.* This change deploys a chart and image for a Claude Enterprise MCP tunnel named `mcp-tunnel`. An install with another name uses that name in every command. Argo CD follows the Helm instructions wherever it has none of its own. For a research preview tunnel, the contingencies hold only on release 3.0.0 or later.

*Gate: release verification.* We install or run nothing that fails cosign verification.

- `tuf refresh failed`: open the connection to `tuf-repo-cdn.sigstore.dev`, or verify from a different machine.
- `no signatures found`: confirm three things and verify again. Cosign is version 3 or later, the address is the public one on `us-docker.pkg.dev`, and the digest matches the MCP tunnel releases list.

*Contingency 1: the sync fails at setup.* Read the setup log and correct the error that it shows.

```bash
kubectl -n mcp-tunnel logs job/mcp-tunnel-setup
```

Clean up only after that, since the next command removes the setup Job together with its log.

```bash
kubectl delete job,sa,role,rolebinding,netpol -n mcp-tunnel \
  --field-selector metadata.name=mcp-tunnel-setup
```

An object that stays needs its `argocd.argoproj.io/hook-finalizer` finalizer removed, for example with `kubectl edit`. Start a new sync. Should it fail immediately with the first sync's message, sync one more time.

*Contingency 2: the tunnel has no room.* If a tunnel client logs `relay reports this tunnel at capacity`, stop a client that isn't needed and stay under the tunnel maximum. One way is to lower `gateway.replicaCount` and apply the change. If this install has to run at the limit, change its rollout strategy.